Every Claude call in a sports-league app is brief: a one-line match recap here, a caption there. During code review, a teammate notices the same 30-second deadline pasted beside each call, and two newer calls that forgot it.

Setting the limit once on the client fixes the repetition. In the Anthropic Java SDK, the client builder has a `timeout` method that takes a `java.time.Duration` and becomes the default for all method calls made through that client:

```java
import com.anthropic.client.AnthropicClient;
import com.anthropic.client.okhttp.AnthropicOkHttpClient;
import java.time.Duration;

AnthropicClient client = AnthropicOkHttpClient.builder()
    .fromEnv()
    .timeout(Duration.ofSeconds(30))
    .build();
```

Without it, non-streaming requests wait up to 10 minutes. One caution applies if the app later streams replies: a timeout on the whole request also ends any stream that lasts longer than that duration.